**"or null" in a prompt: allowed but unexplained**

A prompt line ending in "or null" permits a null value but never tells the model when null applies. Claude Academy's Meridian demo, recorded in August 2026, showed the effect. The extraction prompt's `top_risk` line ended that way, and 10 test reports had no risk section, so null was the expected answer. Claude Haiku 4.5 wrote a sentence naming a risk in 5 of those 10 reports. Results will differ on newer models.